**For years I've given my lowest group a reading while the others run the lab. Would the `k12-lesson-differentiation` skill count that as differentiation?**

It would not. Rule R2 of the skill's science reference, in anthropics/k12-teacher-skills, holds that reducing cognitive scope for below-level students is not differentiation. It names three ways of reducing scope: removing a dimension, replacing investigation with a reading, or simplifying the phenomenon.

R2 also requires engagement to be preserved at the Below tier. Claude is told not to hand the At and Above tiers interesting open-ended investigations while the Below tier gets a structured worksheet. In the rule's words, "All tiers investigate the same phenomenon — with different supports, not different tasks."